The `request_counts` fields on a batch retrieved with the Anthropic Python SDK serve different moments of a Message Batches API job, the Claude API's asynchronous way to run Messages API requests. During polling, `processing` shows how many requests are still being worked on. After `processing_status` becomes `"ended"`, `succeeded` and `errored` give the totals.

```python
batch = client.messages.batches.retrieve(message_batch.id)
if batch.processing_status == "ended":
    print(batch.request_counts.succeeded, batch.request_counts.errored)
else:
    print(batch.request_counts.processing)
```